**Briefing: The Opening of the Statistical Considerations Chapter**

*Subject.* Section 9, "Statistical Considerations", of the NIH/FDA clinical trial protocol template used by the clinical-trial-protocol skill in Anthropic's anthropics/healthcare repository.

*Purpose of the chapter.* No text goes directly under the Section 9 heading. Its subsections should describe the statistical tests and analysis plans for the protocol. They should also indicate how the study will answer the most important questions with precision and a minimum of bias, while remaining feasible.

*Outside references.* The template notes that many of the elements can be found in two documents. One is the ICH Guidance for Industry E9, "Statistical Principles for Clinical Trials", from the International Conference on Harmonisation. The other is the CONSORT statement, which describes standards for improving the quality of reporting randomized controlled trials.

*The Statistical Analysis Plan.* The protocol must state whether there will be a formal Statistical Analysis Plan (SAP). A formal SAP should be finished prior to database lock and unblinding of the study data. It generally carries extra statistical detail, for example more on analysis populations and a summary of statistical strategies. When a separate SAP will be developed, the statistical subsections of the protocol can be summarized.

*Hypotheses.* The first subsection, 9.1 "Statistical Hypotheses", calls for formal and testable null and alternative hypotheses for the primary and key secondary endpoints. Two things have to be specified. The first is the type of comparison, such as superiority, equivalence or non-inferiority, or dose response. The second is the time period for which each endpoint will be analyzed. Separate entry points are provided for primary efficacy endpoints and secondary efficacy endpoints.

*Caution.* According to the skill's README, generated protocols do not substitute for professional biostatistician review, FDA Pre-Submission meetings, or legal review.